# Decision guide: which Claude Cowork feature fits your content task?

Marketing work in Claude Cowork can draw on a plugin, its skills, projects and scheduled tasks. Start from what you need done.

**You want one toolkit for marketing.** Add the Marketing plugin. It covers creating content, planning campaigns and analyzing performance across marketing channels, and it helps you keep the brand voice consistent, track competitors and report on what's working. Where an admin manages plugins, it may not be available to you yet.

**You need new copy written.** Use the plugin's `/draft-content` skill. It drafts blog posts, social media, email newsletters, landing pages, press releases and case studies, and it supplies channel-specific formatting and SEO recommendations.

**The copy exists and needs checking.** Use `/brand-review`, from the same plugin. It compares content with your brand voice, your style guide and your messaging pillars.

**You have several campaigns rather than one.** A single campaign can live in its own working folder, such as `Content / Spring-Launch`. For work that spans campaigns, create a project from the parent `Content` folder, which keeps the brand guide and voice rules attached.

**Briefs keep arriving and you want drafts waiting.** Set up a scheduled task, either by asking Claude or by opening Scheduled in the sidebar. One example runs at 9am every weekday, looks in `Content` for new briefs, runs `/draft-content` on each of them and writes the full content set to a campaign subfolder.

| Need | Choice |
|---|---|
| Write assets | `/draft-content` |
| Check assets against the brand | `/brand-review` |
| Keep voice rules across campaigns | Project from the parent folder |
| Draft on a timetable | Scheduled task |